Chronograph's Customer Success team maintains proactive client management at scale by bringing internal notes, email context, CRM data and product usage metadata together in Claude's context windows. Anthropic's case study on the company's use of Claude Enterprise gives an example. Within two weeks of starting, a junior Client Management team member successfully explained Chronograph's GraphQL API to a client. The employee combined client context from HubSpot MCP, internal documentation from Notion MCP, and Claude's understanding of GraphQL. MCP is the Model Context Protocol, which connects business systems to Claude.